An operations supervisor manages a team where every customer wants things done slightly differently, and each special arrangement adds another step to the day. He wants to know how a hedge fund administrator deals with the same problem. At Morgan Stanley Fund Services (MSFS), which provides back-office operations for hedge funds, client-specific rules and exceptions add steps to the workflows teams navigate each day. According to Anthropic's December 18, 2026 article, Claude-powered agents can help handle those rules, investigate exceptions, and work through complex processes. The reason for using them is that administering hedge funds typically requires more manual work as the funds become more complex. MSFS is using agents to take on that work and serve clients faster as they grow.